**My Claude API agent can already do everything through bash. Why would I bother defining a separate tool for something bash handles fine?**

The benefit goes to your harness, the code that handles Claude's tool calls. Through bash, the harness sees one opaque command string whatever the action is. Promoting an action to a dedicated tool, meaning a tool defined for that one action, gives the harness an action-specific hook with typed arguments. With that hook it can do four things:

- Intercept the call.
- Gate it, for example behind user confirmation.
- Render it in custom UI.
- Audit it.

Take sending a message. As a dedicated `send_email` tool, the call identifies the action and carries typed arguments, so the harness can hold it until the user confirms. Inside a shell command, the same action is just more text.